# What a Claude Desktop zip export carries, and what it leaves

Where an organization allows it, a person using Claude Desktop with Claude for Government can move to a new computer by exporting data to a zip file and importing that file on the other machine. The operation is a copy. Nothing syncs between the two computers, and the data stays on the old one, which should be kept until the move is complete.

What arrives depends on a question asked during the import. Claude Desktop asks whether the file is the person's own export, and someone who made the file selects **Import as my own**. That choice brings over conversations, the files in them, and Claude's memory. Three more kinds of data follow if the organization allows them: saved skills (a skill teaches Claude one task), uploaded plugins (a plugin packages skills and commands), and scheduled tasks. All three arrive turned off.

The zip file can also hold material from Claude for Government Web, the web app. If the Web import was run on the old computer, the web app's chats and projects travel in the zip file as well. The Web import alone cannot replace the zip file, because it brings only what was in the web app and none of the work done in Claude Desktop.

Other data remains behind, such as sign-ins, connectors, and folders that were added to a project or task.

The file itself is unencrypted. It should be kept private, copied to the new computer only in a way the organization allows, and deleted in every place it was copied to once it is no longer needed.